**Channel name rules** in Claude Tag steer where Claude works in Slack by matching channel names, so an admin doesn't have to configure each channel one by one. The rules come in two parts, a **Blocked channel patterns** list and an **Auto-join channels** table. Both sit in the **Channels** group on the **Advanced** tab, which appears on the **Slack** page and on each workspace's page under **Claude's access > Channels**.